**ticket-deflector: where its value lies**

The ticket-deflector skill in Anthropic's small-business plugin is valuable, according to its gotchas file (a list of its likely failure cases), because its customer responses sound like the business owner wrote them. A bland corporate draft gets rewritten from scratch, and the effort is wasted. The file's bad example reads:

> Dear Customer,
>
> Thank you for reaching out. We apologize for any inconvenience and are committed to resolving your issue in a timely manner. Please allow 3–5 business days for processing.
>
> Sincerely, Customer Support